The `ai-tool-handoff` skill, found in the corporate-legal plugin of Anthropic's claude-for-legal repository, does not run Luminance or Kira. Its role covers two things: managing the handoff of high-volume clause extraction to the bulk-review tool, and performing QA on what comes back. The extraction itself is run by a human or through the tool's own interface.